Stopping halfway through a streamed Claude response has a tracing consequence in the Anthropic SDK. Say a handler reads only the first part of a reply and then returns. With OpenTelemetry tracing on, the SDK is still waiting for the stream to be fully consumed or closed, and until one of those happens the request's span remains unfinished. Closing the partly read stream is the fix. The span affected is `anthropic.messages.create`, the one that the SDK emits for the message request.